Some organizations using Claude's most capable models have their own employees, not Anthropic's reviewers, look at flagged activity. The flagging is automated and operated by Anthropic, and each flagged case is called a Safety Case. This split of duties, with Anthropic Human Review permanently switched off and the customer's team doing the review, is how Enterprise Frontier Safeguards (EFS) works. EFS is in beta and open to eligible organizations.